A real-estate photo editing service is removing automated session review from its self-hosted Claude Managed Agents server entirely. One retouching agent is still paused from last week's check, and the team needs it for tomorrow's orders.

The order of steps matters when shutting down risk detection. In the console, **More actions** followed by **Turn off risk detection** stops the checks. To turn off the feature on the server too:

1. Resume the retouching agent and any other paused agent that should run again. An administrator clicks **Resume** on each agent's page. The console can't resume them afterward.
2. In the settings file, set `serve: false` under `risk_detection`.
3. Apply the change.

On Docker Compose, a `CMA_RISK_DETECTION__SERVE` line in `.env` overrides the settings file, so delete it and follow the Docker Compose restart step.